**Briefing: what a firm still owns after adopting matter workspaces**

*Subject:* the `matter-workspace` skill in the litigation-legal plugin, from Anthropic's claude-for-legal GitHub repository. The skill calls itself a thin file-management layer that keeps matters apart.

**What it records.** Every matter gets a `matter.md` file built from a fixed template. At the top sits a work-product header, which the plugin config varies by role. Below are the slug (the matter's folder name), opened date, status and confidentiality level, and then sections covering parties, matter type, key facts, matter-specific overrides, related matters and confidentiality notes. Overrides capture any point where this single matter departs from the practice-level playbook, such as "LoL cap: client requires 24 months, not house standard 12."

**How matters are classified.** At intake, the skill points Claude to the practice profile for typical categories. The litigation-legal list has seven: contract dispute, employment, IP, regulatory / investigation, product liability, class action and other.

**What it leaves to others.** The skill names four tasks outside its scope.

1. *Conflicts.* No conflicts check is run. That duty stays with the practitioner or firm, and the parties on file are only those the user declared.
2. *Retention.* Closing a matter archives it and deletes nothing. Retention policy is not covered.
3. *Output routing.* The substantive skill, meaning the one producing the work, chooses where to write. The workspace skill supplies only the identity of the active folder.
4. *Cross-matter judgment.* Whether skills may read across matters depends on the `Cross-matter context:` flag in the practice-level CLAUDE.md. The skill obeys the flag and forms no view on whether such access is appropriate.